Danielle administers her company's Claude Enterprise organization. Among her duties is the list of network addresses that the organization allows, and she would like to handle that list from a script. She wants to know whether Anthropic offers a programmatic way to do it, and since when.

It does, in beta. On Dec 9, 2026, Anthropic announced that the IP Allowlist API was available in beta. An IP allowlist is an organization's list of permitted IP addresses, and the announcement said that Claude Enterprise and Claude Console organizations could now manage theirs with the Admin API.

Danielle's organization is on Claude Enterprise, one of the two types named, and the beta is for eligible organizations of those types. If hers is eligible, her script can read the allowlist and replace it through the Admin API.